**`organization_ids[]`, `actor_ids[]`, and `user_ids[]` by endpoint**

These three Claude Compliance API filters narrow queries by organization or by person.

| Query | By organization | By person |
| --- | --- | --- |
| Activity Feed | `organization_ids[]` | `actor_ids[]` |
| Chats and messages | `organization_ids[]` | `user_ids[]` |
| Remote session list | `organization_ids[]` | `user_ids[]` |

`organization_ids[]` accepts a bare `uuid` or an `org_`-prefixed ID. The person filters take the `user_...` IDs that List organization users returns.